The completion notification is currently the only email that Claude Academy, Anthropic's learning site, sends. It goes out when a learner earns a completion badge, the credential issued for passing a course's quizzes. Academy treats this message as a transactional record of the credential, and for that reason it offers no way to unsubscribe from it.